**What can I actually configure for a Slack channel with the Claude Tag API, and must I send everything each time?**

There are six settings in the Claude Tag API (in beta, for Claude Enterprise organizations only): `enabled`, `instructions`, `model`, `environment_id`, `guest_policy` and `reply_mode`. You don't have to send them all. Every one of the six is optional in a request, so a `settings` object that only turns Claude on can be this small:

```json
{"enabled": true}
```

Responses work the other way around. A response always holds all six settings, however few you sent, so your parsing code can expect each of them to be present.